Extended Thinking gives Claude Opus 5.5 space to think step by step before responding. It is optional for a learning diagnostic in Claude, a conversation in which the model questions a person to find a hidden misconception. Because that task calls for careful reasoning about how the person's knowledge is structured, the extra reasoning depth makes the diagnostic more precise. The user can see Claude's thinking process as it works through the problem.